# Client View and Component View in the Zoom Meeting SDK for Web

The Zoom Meeting SDK for Web can be integrated in two ways, and the partner-built Zoom plugin in Anthropic's knowledge-work-plugins repository treats confusion between them as a recurring forum topic.

| | Client View | Component View |
|---|---|---|
| Delivery | CDN | npm |
| Entry point | `ZoomMtg.*` | `ZoomMtgEmbedded.createClient()` |
| API style | Callbacks | Promises |

**UI questions depend on the view.** When a developer asks about hiding UI, the toolbar or meeting info, the plugin's Meeting SDK reference says to confirm first which view is in use. Some UI changes are possible in only one of the two, and some are not supported at all.

**A Client View detail.** Web Client View uses the casing `passWord`, with a capital W. Confirming that casing is one item on the plugin's checklist for web join failures and timeouts.

**Component View details.** Two pieces of advice name Component View. For performance problems such as high CPU usage, gallery view availability and low-end devices, the checklist says to avoid rendering unnecessary DOM or video elements there. It also says to reduce subscribed video streams or lower quality where supported, and to confirm device and browser constraints, since some behavior is expected.

The second piece concerns hiding the passcode, meeting info or invite URL. An answer should separate what official SDK flags and APIs support from what they don't. If the goal is not leaking the passcode, the most reliable approach is usually to leave invite UI unrendered where the developer controls that surface (Component View), use meeting settings that reduce exposure, keep the passcode out of one's own UI, and not log it client-side.